**Q: I'm nervous about stacking context features on one Claude agent. Are they meant to be alternatives, or can a single long-running agent use several?**

It can use several. Claude Platform's four approaches (tool search, programmatic tool calling, prompt caching and context editing) can be used together, because each solves a different part of the problem.

Take a long-running agent with a big tool list. Tool search loads fewer tool definitions by letting Claude discover tools on demand. Prompt caching amortizes the cost of the remaining definitions across requests. Context editing trims stale `tool_result` blocks as the conversation grows. If the agent also shows repetitive chains of small calls, programmatic tool calling can collapse them into one script run in Anthropic's code execution sandbox.